Whether a team uses the mixpanel-headless SDK or the Mixpanel MCP server, one plugin in the Claude marketplace is listed as compatible with its setup. The two are given as options joined by "or", so either one is a supported companion. That plugin, which gives AI coding agents a set of Mixpanel skills, appears in the marketplace under the name Mixpanel.